The Messages API and Managed Agents make up the full list of APIs with OpenTelemetry support on Claude Platform. Their reach is unequal. Messages API tracing spans seven platforms: the Claude API, Claude Platform on AWS, Claude Models on Google Cloud (Anthropic managed), Amazon Bedrock, Amazon Bedrock (bedrock-runtime), Claude Models on Google Cloud (Google managed) and Microsoft Foundry. Managed Agents tracing is listed on the first three of those. Wherever either API is listed, all models are covered.